**Effects of Claude Tag deleting its own message**

When Claude Tag, the Claude app for Slack, deletes one of its own messages at someone's request, three things follow:

* The deletion is permanent.
* If the deleted message started a thread that has replies, Slack keeps the replies.
* Deleting the message from Slack doesn't remove it from the session's transcript.

Claude can do this only for messages posted by the conversation's current session.